In a law school clinic using Anthropic's legal-clinic plugin (claude-for-legal GitHub repository), the choice to accept lower-confidence legal sources belongs to the supervising attorney. To keep it there, `/legal-clinic:memo` directs Claude to report a thin or empty result from a configured research tool and halt, instead of quietly substituting web search results or its own model knowledge for the missing rule. The skill names this instruction "No silent supplement."